`compact()` is the method of `TraditionalCompactingChatSession`, in the Claude Cookbook's Python recipe "Session memory compaction", that asks Claude for a summary of the conversation. It sends the history through the `add_cache_control` helper, which marks the last user message for prompt caching, and appends the summarization prompt `SESSION_MEMORY_PROMPT` as a user message. The system prompt is the one used in the main chat, so the request shares the cache. `MODEL` is `"claude-sonnet-4-6"`.

```python
response = client.messages.create(
    model=MODEL,
    max_tokens=5000,
    system=self.system_message,  # Same as main chat for cache sharing
    messages=add_cache_control(self.messages)
    + [{"role": "user", "content": SESSION_MEMORY_PROMPT}],
)
```